**Route map for `ListAccountUsage` and `ListAccountCost`**

`ListAccountCost` and `ListAccountUsage` each authorize one route of the Usage and Cost Analytics API on Claude Platform on AWS:

```text
ListAccountUsage   GET /v1/organizations/analytics/usage
ListAccountCost    GET /v1/organizations/analytics/cost
```

Both IAM actions are account-scoped. Putting a workspace ARN on either one has no effect, so the policy statement uses `Resource: "*"`. A principal that calls both routes needs both actions.